**Code review: a Python monitor for Google-managed storage status**

The script under review polls the Claude API's Get Google-Managed Project Data Controls endpoint (beta, `anthropic-beta: google-managed-data-controls-2026-09-01`), which describes the Cloud Storage buckets set per region for Claude on Google Cloud's Agent Platform. `data` is the parsed JSON response of a project whose `storage` control is enabled.

```python
def report(data, last_seen):
    if data["updated_at"] == last_seen:
        return
    for region, status in data["storage"]["status"].items():
        print(region, status["effective_bucket"]["bucket_name"])
```

**Comment 1: the early return hides suspensions.** `updated_at` is the RFC 3339 time of the last update that changed a control or the last change in a region's status, with exceptions. It does not move when a region starts or stops reading `suspended`, when only `last_checked_at` changes, or when a retired entry is removed. `suspended` means that Anthropic has withdrawn or paused its approval of customer-owned storage for the project and the region does not apply the control. Inspect the statuses on every poll.

**Comment 2: `effective_bucket` can be `null`.** The field holds the `bucket_name` and `project_number` of the bucket that the region applies now, and it is `null` when the region applies none. Indexing into `None` raises an error.

**Comment 3: print the type.** Without it, the output cannot show `not_configured`, which means that no bucket is set for the region. It also hides the case where a replacement bucket is `pending` or `failed` and `effective_bucket` is the previous bucket.

Revised version:

```python
def report(data):
    for region, status in data["storage"]["status"].items():
        bucket = status["effective_bucket"]
        name = bucket["bucket_name"] if bucket else None
        print(region, status["type"], name)
```